**Our backend is half Java, half TypeScript. Which side gets SDK support for the memory tool, and how much does that support take off our plate?**

Both sides are covered. Helper classes or functions for implementing the backend of the Claude API memory tool ship in four SDKs: Python, TypeScript, Java and C#. You can build on whichever service suits you.

The helpers don't change who owns the data. Memory is a client-side tool: Claude works on files in a `/memories` directory, and the storage behind them is controlled by the implementation that you write. Access control is the gap to plan for, because the reference implementations have none built in. If several users share the system, your tool handlers need per-user memory directories and authentication.